**Q: My computer use agent isn't missing by a few pixels. It picks a completely different button. Where should I look?**

Start with the instruction and the layout. Anthropic's May 13, 2026 guide "Best practices for computer and browser use with Claude", whose advice applies to the Claude 4.6 family and Opus 4.7, names three likely causes of a wrong-element click: an ambiguous instruction ("click Submit" when several submit-like buttons exist), visually similar elements near the target, or a UI too complex for a single instruction.

The guide suggests writing more specific prompts that include positional context, such as "click the blue Submit button in the bottom-right of the form". It also suggests breaking complex interactions into smaller steps and giving the model additional context about how the page is laid out.